A support team may run on Intercom, on Zendesk, or on some other support tool with an MCP server, and a plugin's files need a way to refer to whichever one is in use. Anthropic's Customer Support plugin, published in the knowledge-work-plugins GitHub repository, handles this by naming the category in place of a product. Any of those tools might be what is meant where a file reads:

```
~~support platform
```

The general form of this placeholder is `~~category`, and it means the tool that the user connects for that category.